Container reuse is a feature of the Claude API's code execution tool. The container, which is the isolated environment where Claude runs code, does not disappear when a request finishes. It persists for 30 days, and later requests can use it again. To do so, an application takes `container.id` from a response and passes it to subsequent requests, which keeps state such as files available.